**What does Claude.ai actually hand back if I ask for a landing page whose cards stack on phones?**

Anthropic's article "Build responsive web layouts" (October 10, 2025) showed code Claude.ai generated for a product landing page. It included a viewport meta tag, a fixed header and a mobile-first grid, meaning the base style is one column and media queries add columns on wider screens. Excerpted:

```html
<meta name="viewport" content="width=device-width, initial-scale=1.0">
```

```css
.header {
  position: fixed;
  top: 0;
  width: 100%;
  z-index: 100;
}

.feature-grid {
  display: grid;
  grid-template-columns: 1fr;
}

/* Tablet and up: 2 columns */
@media (min-width: 768px) {
  .feature-grid {
    grid-template-columns: repeat(2, 1fr);
  }
}

/* Desktop: 3 columns */
@media (min-width: 1024px) {
  .feature-grid {
    grid-template-columns: repeat(3, 1fr);
  }
}
```

The feature cards stack below 768px, sit in two columns from 768px, and form three columns from 1024px.